**Limits of a breakpoint placed on a tool result**

A cache breakpoint caches the content that precedes it, thinking blocks included. Set on a `tool_result` (a tool's returned output), it therefore covers any thinking block that came before the tool call. It can't keep that block in place on a model that strips earlier thinking. A later user message that isn't a tool result removes the block, and the prompt cache misses from there. Claude Haiku 4.5 behaves this way by default, along with Claude Sonnet 4.5, Claude Opus 4.1, Claude Opus 4 and Claude Sonnet 4 on platforms that still serve them.